**Writing a Claude Office add-in export to disk**

Getting an actual copy of Claude Office add-in data, and not just a listing, requires telling the export script where to put it. On a Windows PC, the example command in Anthropic's `claude-for-msft-365-install` plugin passes the destination to the PowerShell script with `-Out`:

```powershell
.\scripts\export-addin-data.ps1 -Out "$env:USERPROFILE\claude-export"
```

A Mac uses the shell script, sets `umask 077` first, and gives the destination with `--out`:

```bash
(umask 077; ./scripts/export-addin-data.sh --out ~/claude-export)
```